**Q: A colleague told me the Texas and Washington attorneys general both offer RSS, so reg-feed-watcher can use feeds for them. Is that right?**

Yes, although the two work a little differently. In the Regulatory Source Catalog for the reg-feed-watcher skill, part of the regulatory-legal plugin in Anthropic's claude-for-legal repository, the Texas Attorney General's news releases have a direct RSS URL: `https://www2.texasattorneygeneral.gov/feeds/feeds.php?feed=pr`. For the Washington Attorney General, the catalog gives the news page, `https://www.atg.wa.gov/news`, where RSS is an option on the page. Washington has separate feeds for news, AGO opinions and consumer alerts, and you subscribe to them from that page. Neither office requires authentication. The catalog verified its URLs as of May 2026 and advises checking again if a feed stops returning results.